**My Claude Managed Agents outcome evaluations seem all over the place. The rubric has lines like "The data looks good." I figured loose wording would give the grader room for judgment. Was that a mistake?**

Loose wording is a likely cause. In Claude Managed Agents outcomes (beta, header `managed-agents-2026-04-01`), the grader that evaluates the agent's artifact scores every criterion in your markdown rubric independently, and vague criteria produce noisy evaluations.

Rewrite each line as something explicit and gradeable. "The data looks good" names nothing to check. "The CSV contains a price column with numeric values" names a file type, a column and a property. For a financial model, a criterion in the same style would be "Terminal growth rate does not exceed long-term GDP growth."